The "CLAUDE.md Quality Report" is the output format of the claude-md-improver skill in the CLAUDE.md Management plugin (anthropics/claude-plugins-official). It opens with a summary of files found, average score out of 100 and files needing update. A file-by-file assessment follows, giving each file a score and grade, a table of criteria, its issues and recommended additions. The table allots points this way:

```
| Criterion | Score | Notes |
|---|---|---|
| Commands/workflows | X/20 | ... |
| Architecture clarity | X/20 | ... |
| Non-obvious patterns | X/15 | ... |
| Conciseness | X/15 | ... |
| Currency | X/15 | ... |
| Actionability | X/15 | ... |
```